Matching a team's taste on ambiguous calls with minimal guidance was one of three behaviors that Yusuke Kaji's team at Rakuten singled out in July 2026. A second was going back to first principles at every step, unprompted, by re-validating against the original intent. The third was noticing a mid-task change of state and fixing a wrong assumption before acting on it. The team said these behaviors set Claude Fable 5 apart from the models before it.